The hiring-screener skill in Anthropic's Small Business plugin tells Claude to show every candidate message and every calendar invite to the owner before it sends, with "No exceptions and no batching past the owner's eyes." Messages are presented in groups with counts, so that approving forty is one decision and not forty. The skill's example lists 3 interview invites, 2 holds, 31 declines and 4 question emails for the "cannot assess" group, and ends by asking, "Want to read any of them before I send?"